"Tests not detected in transcript!" is the first line of a message from the hookify plugin, which is published in Anthropic's claude-plugins-official GitHub repository. After that opening, the text says, "Before stopping, please run tests to verify your changes work correctly." It then points to `npm test`, `pytest` and `cargo test` as test commands to look for. The message appears when hookify's example rule `require-tests-run` triggers.